# When Less Is the Answer: Negative Findings in Claude API Latency Work

A measured latency search weighs many changes to a Claude API workload on an eval, and several of its rules deal with outcomes in which something is removed, rejected or left undone.

The smallest such outcome concerns one change. Late in the search, each kept change is removed once from the result that carries it. If the removal leaves the thing the change targets with no measurable difference, the change is taken out for good. Between two setups that measure alike, the one with fewer changes is better.

The largest concerns the whole search. Two results are chosen: the best at no more than today's cost per task, and the best within the agreed cost limit. The baseline, which is the current setup, can win both. The finding is then stated as "no changes recommended".

Between these lies unfinished work. A search has four possible endings. The plan may be done, with every lever measured and the sweep and combinations run. The latency target may be met, in which case an unattended search stops searching, and an attended one asks whether to continue with "stop here" recommended. The budget or time may fall to what was held back. Or the person who approved the search may call a stop. The first three still proceed through the closing stages, from choosing the two results to the final re-run. The fourth bills nothing more and reports what stands.

Under all four endings the report names its gaps. It lists untried levers, configurations never run and combinations never crossed, and gives each an expected size and a price to test.